A plumbing company's owner is short on time and would like a one-paragraph recap of timecard problems with a single yes at the end. The payroll-prep skill in Anthropic's small-business plugin directs Claude to work differently. A flag is a noted anomaly, such as a missing clock-out or unusual overtime, and each flag is attached to the person it affects so that it is not buried in a summary. The review is not batched either: the rule is one decision per person per issue, because each flag concerns someone's pay. Claude also keeps the comparison with the prior period and explains any move over 10%. The skill calls a large move with no explanation "the most useful warning available." The plumber therefore answers each flag separately and hears why the total changed.